Keeping its surface area minimal is the recommended practice for an app built on the Zoom Video SDK for macOS, since a large framework bundle may contain unrelated symbols. The wording is "Large framework bundles may include unrelated symbols; keep your surface area minimal," and it comes from the macOS versioning and compatibility reference in the Zoom plugin for Claude, a partner-built plugin in anthropics/knowledge-work-plugins.